**Handling a non-English task without examples**

Asking Claude a question in Korean or German, with no sample answers in the prompt, is a zero-shot task in another language. Anthropic names this kind of task as an area where Claude performs particularly well across languages. More broadly, Claude keeps strong performance in other languages when measured against English. On Claude Platform the capability behind this behavior is called multilingual support, and it has stable status.